**I'm new to tool use with the Claude API. What does Anthropic's "Build a tool-using agent" tutorial cover, and where does it end up?**

Anthropic's tutorial builds a calendar-management agent in five stages called rings, each a standalone runnable program that adds one concept. Ring 1 is a single hardcoded tool call: one tool (`create_calendar_event`), one user message, one result. Later rings grow that into a production-shaped agent that copes with multiple tools, parallel tool calls and tool errors, using an agentic loop that you write by hand: call the API, check `stop_reason`, run tools, append results, repeat. Ring 5 replaces that manual loop with the SDK tool runner, the beta helper `client.beta.messages.tool_runner()` in Python, which cuts the code to roughly half the lines.